Custom tools served by a self-hosted sandbox worker in Claude Managed Agents (beta) execute inside your sandbox. A custom tool is a tool whose implementation is your own code. Its reach is set by the sandbox's configuration: it can use the internal services, the credentials and the network egress you set up for that sandbox, and it has access to nothing beyond them.